Two requests land on the same day for the operator of a florist chain's ordering agent. One colleague wants a model that the server doesn't list yet. Another wants shorter maximum replies from a model that it does list. The operator expects two separate mechanisms and a long block of copied properties.

A single setting covers both on a self-hosted Claude Managed Agents server. `models.settings`, keyed by model ID and available only in the YAML settings file, holds changes to the server's built-in model catalog. Each entry either adds a model or changes one that the catalog already has.

For the existing model, the entry needs only the field that changes, here `max_tokens`. Any field left out keeps its built-in value, so nothing else has to be copied. An added model can have required fields, such as `fast_supported`.